Sign-in to an Enterprise Admin Console organization changed in Claude Code 2.1.337. Signing in now keeps the computer's managed allow rules and its default mode. It also keeps the computer's status line and MCP server list, with one condition: those two are kept unless the console has its own. The Enterprise Admin Console is where Anthropic lets such organizations be managed.